# Worked example: bringing your own CA to an MCP tunnel

A team is installing a Claude Enterprise MCP tunnel with Helm in a cluster that can't reach `api.anthropic.com`. That calls for the "Your own CA" option: the team creates the certificate authority (CA) and hands it to the stack's setup component. The install and namespace are named `mcp-tunnel`.

The company CA is not a candidate. The CA key will sit in a Kubernetes Secret, and anyone able to read the namespace's Secrets can read it (with Docker Compose, the exposed location is `data/`). The engineer instead makes a CA used by this tunnel alone, working in a new, empty directory with OpenSSL 3 in bash or zsh:

```bash
(umask 077; openssl req -x509 -newkey ec -pkeyopt ec_paramgen_curve:secp384r1 \
  -pkeyopt ec_param_enc:named_curve -nodes -sha384 -days 1825 -keyout ca.key -out ca.crt \
  -config <(printf '%s\n' '[req]' prompt=no distinguished_name=dn x509_extensions=ca \
    '[dn]' 'CN=MCP Tunnel CA' '[ca]' basicConstraints=critical,CA:TRUE,pathlen:0 \
    keyUsage=critical,keyCertSign,cRLSign subjectKeyIdentifier=hash))
```

Next, the engineer works with an Owner to add the CA to the tunnel. The `certificates` block of `values.yaml` is then replaced:

```yaml
certificates:
  caSecret: tunnel-ca
```

From the directory that holds both files, one command creates the Secret that the setup component uses:

```bash
kubectl -n mcp-tunnel create secret generic tunnel-ca \
  --from-file=ca.crt --from-file=ca.key
```

With the Secret in place, `ca.key` moves out of the creation directory and into the team's secrets manager. Had the team reused an existing CA, the step would have been to delete the working copy of the key.

The `-days 1825` flag gives the CA a life of 5 years. Replacement has to happen more than 90 days ahead of expiry, so the engineer schedules it against that earlier date.